Breaking Claude Code spending down by person can be done through either of two APIs. When productivity metrics are wanted next to per-user estimated costs, the Claude Code Analytics API provides both. A per-user cost breakdown also comes from a cost query limited to the Claude Code product and grouped by user, which is sent to the cost endpoint of the Usage and Cost Analytics API (beta) with these parameters:

```text
products[]=claude_code&group_by[]=actor
```